**Glossary: data residency terms on Claude Platform**

**Data residency.** The geographic controls that decide where Claude Platform processes data and where it stores it. The feature is stable. It is eligible for zero data retention (ZDR), although restrictions apply to Covered Models. It consists of two settings, inference geo and workspace geo, and neither depends on the other.

**Inference geo.** The geography in which the model itself runs. It is decided request by request, either by the `inference_geo` API parameter (supported on Claude 4.6 and later models) or by a default stored on the workspace.

**Workspace geo.** The geography in which data is kept at rest and in which endpoint processing takes place. It belongs to the workspace as a whole and is configured in the Claude Console. A request that sets `inference_geo` does not change it.

**Endpoint processing.** Work such as image transcoding and code execution. Its location follows workspace geo rather than inference geo.

**`allowed_inference_geos`.** A workspace setting that lists the inference geos the workspace may use. When a request names an `inference_geo` that is missing from the list, the API answers with a 400 error.

**`default_inference_geo`.** A workspace setting that supplies the geo for requests that carry no `inference_geo`. Its value has to be a member of the allowed list. It is a fallback and not a lock: a request can replace it with any other geo that the workspace allows.

Workspace geo is not configurable on Claude Platform on AWS. On Claude Models on Google Cloud (Anthropic managed), neither workspace geo nor the two workspace inference settings can be configured.